When a Google Doc changes after it was added to a Claude chat or project, Claude still works with the newest version. A plan that a user revises in Google Docs, for example, is current in the private project that holds it (shared projects cannot add Drive files). The cause is direct syncing from Google Drive, which applies to Google Docs brought in through Claude's Google Drive connector.